**The `POD` variable in the Kubernetes stop commands**

`POD` holds the pod's name for the cases where it differs from the sandbox's name. When stopping a self-hosted Claude Managed Agents sandbox, you fill it from the `agents.x-k8s.io/pod-name` annotation of the `sandbox` object, whose name is in `SANDBOX`. The command is identical on GKE and on other Kubernetes:

```bash
POD=$(kubectl -n cma get sandbox "${SANDBOX:?}" \
  -o jsonpath='{.metadata.annotations.agents\.x-k8s\.io/pod-name}')
kubectl -n cma delete pod "${POD:-${SANDBOX:?}}" --grace-period=1
```

An empty `POD` makes the delete use the sandbox's name instead.